**Q: Which parts of MCP Inspector V2 were actually underway when the group got its charter, and who owned them?**

The charter of the Model Context Protocol (MCP) Inspector V2 Working Group, adopted on 2026-04-11, marked three work items as In Progress:

- The Web Inspector UI, made of "dumb" components in Mantine and TypeScript with real MCP/Core interfaces, was owned by Cliff Hall and Ola Hungerford.
- The Inspector Core shared-code architecture, which provides common MCP and protocol interfaces for all front-ends, was owned by Bob Dickinson.
- The CLI Inspector (command line) and TUI Inspector (terminal UI) were also owned by Bob Dickinson.

The remaining items had the status Planning or Blocked on that date.